**What the Discover phase of oncall-kit produces**

An on-call setup needs a record tying each capability to the connection that provides it. In the fictional run1-webshop example of anthropics/oncall-kit, that record comes out of the first phase, Phase 0 (Discover), and gets written at that phase's gate. A header notes when it was generated (2026-06-02 in the example), which channel it covers (`#checkout-oncall`) and that `oncall-setup` did the probing. The file holding this capability → connection map is `STACK.md`.